**Branding the app, and the logo setting the console doesn't cover**

Lucas handles internal tools for a hotel group. He wants Claude Desktop to carry the company's name, logo and a banner, and he plans to do it all from the Admin Console.

In Claude Desktop on 3P (third-party mode), these are Appearance keys in the managed configuration. Seven work with the Admin Console: `endUserAttribution` (End-user attribution), `deploymentDisplayName` (Deployment display name), `disableConfigDeprecationWarnings` (Hide configuration deprecation warnings), `organizationAnnouncement` (Organization announcement), `banner` (Organization banner), `sessionStatusLine` (Status line) and `disableFeatureDiscovery` (Hide feature announcements).

Two are not marked as working with it: `deploymentDisplaySubtitle` and `deploymentLogo`. Lucas can set the name and banner from the console. For the logo and subtitle he needs another route: unless a key's label says otherwise, an MDM (device management) profile, the local configuration file or a bootstrap server.